After a slow tool call has been answered as running, Claude still needs its outcome. Async tools on the Claude Messages API deliver it as another `tool_result` under the same `tool_use_id`: output without `status` on success, or error text with `"status": "failed"` on failure. To know when to send it, a Python application waits for the first background job to end and gathers all jobs finished by then. The standard library call for that wait is `futures.wait` with `futures.FIRST_COMPLETED`.

```python
futures.wait(running.values(), timeout=seconds, return_when=futures.FIRST_COMPLETED)  # running: futures by ID

success = {"type": "tool_result", "tool_use_id": tool_use_id, "content": "227 passed, 1 failed (test_login)"}
failure = {"type": "tool_result", "tool_use_id": tool_use_id, "content": "api: RuntimeError: The test run was stopped.", "status": "failed"}
```